A wealth adviser is asked what a long-established household goods maker might be worth, and she is unsure how far ahead to forecast a business that barely changes from year to year. For mature or stable companies, the dcf-model skill in Anthropic's financial-services repository, a guide to building discounted cash flow (DCF) models, recommends a shorter projection period of 3-5 years. Growth should be modest, at GDP +1-3%, and margins should be held stable. The discount rate, the weighted average cost of capital (WACC), should sit lower, at 7-9%, compared with the 12-15% the skill suggests for high-growth technology companies. The analytical focus moves to cash generation and capital allocation. The repository's README says its output is draft work for review by a qualified professional and is not investment advice.